Retention rules differ across the three ways of getting Claude Enterprise session data. Anthropic holds Compliance API local sessions (on users' machines) for 6 years by default, for the organization's custom conversation retention period when a finite one is set, or for 30 days where HIPAA readiness is enabled. Anthropic also holds remote sessions (in the cloud), with no default period. OpenTelemetry logs from Cowork and Claude Code sit on your infrastructure and follow your policies.